An archaeology team's field-notes indexer is about to call the Claude API with its workload identity. The developer has a decoded token payload on screen, full of fields, and wants to know which ones matter.

The token is a JWT-SVID, the signed JWT that SPIFFE issues to a workload. For Workload Identity Federation with Anthropic, three of its claims need a check:

- `iss` must be the OIDC Discovery Provider URL registered with Anthropic as the federation issuer.
- `sub` must be the workload's SPIFFE ID, a URI of the form `spiffe://<trust-domain>/<path>`.
- `aud` must contain `https://api.anthropic.com`.

With SPIRE, the token comes from `spire-agent api fetch jwt`. If the team uses a different SPIFFE implementation, the developer fetches a JWT-SVID with that product's CLI or Workload API client, decodes the payload the same way, and checks the same three claims.